One team at an insurance firm has a single automated helper that works well, and the head of internal tools has been asked to repeat the result in four other departments. She does not know how one success becomes a pattern.

The on-demand webinar "How Warp builds self improving agents on Claude", on claude.com, addresses this under the heading "From one-off to org-wide": how to take a single agent use case and turn it into a repeatable automation pattern across teams. Warp founder Zach Lloyd and Anthropic's Applied AI team cover three things. The first is how to capture human feedback signals. The second is how to turn those signals into skill updates. The third is how to expand agents from one-off helpers into systems that compound across an organization.